**Q: Does the compliance feed show me what was actually in a Claude Code managed-settings profile after someone edited it?**

No. The Claude API's compliance activities feed, `GET /v1/compliance/activities`, logs the edit as an activity of type `org_claude_code_managed_settings_profile_updated` (object name `OrgClaudeCodeManagedSettingsProfileUpdated`). That activity is recorded when a Claude Code managed-settings profile is renamed or when its settings document is replaced. The record points to the profile's contents only by identifier and version number, and the settings document itself is not included in it. You can learn from the feed that a particular profile changed and which versions were involved, but the settings themselves do not appear in the activity.